Claude Marketplace is, in Anthropic's description, the place where teams find partner tools and services to help them get more from Claude. Its listings are agents and products made by partner companies. A buyer can browse all of them on the marketplace and can request to buy from any listing. Anthropic described the marketplace this way in its announcement of November 4, 2026.